Planning for a board-game rules assistant has reached a whiteboard question: how widely should the team's own encryption key be usable across its workspaces on Claude Platform on AWS?

For a customer-managed encryption key (CMEK), the conditions in the AWS KMS key policy settle this. Three scopes are available:

1. **Every workspace in the AWS account.** Delete the `StringEquals` entry and keep `ArnLike`.
2. **Listed workspaces only, for encryption and decryption.** Put each workspace's compartment ID in `StringEquals`.
3. **Listed workspaces only, for every call, `kms:DescribeKey` included.** In both service principal statements, replace the `aws:SourceArn` value with a JSON array of full workspace ARNs. `StringEquals` then becomes optional.

Anthropic's sample policy is written for the second scope, so copying it and filling in the placeholders gives the team that one. Whenever the policy carries a list, it must name every workspace that the key is already attached to.